**When a Plugin's name is already held in the marketplace**

If a plugin marketplace already holds a given name, the Claude API answers with HTTP status 409. The response may point to the Plugin that holds the name through `plugin_id`, but a client cannot count on that value: the field is typed `optional string or null` and can be absent. It sits in a `PluginNameTakenErrorDetails` object, and the code that marks this error is:

```
error_code: "plugin_name_taken"
```